**I've written Win32 apps for years. For the main loop of a Zoom Windows SDK app, a plain blocking `GetMessage()` loop is fine, right?**

Yes. The Zoom plugin's Windows message loop guide, in Anthropic's knowledge-work-plugins repository, gives a blocking `GetMessage()` pattern for exactly that job. After initializing the SDK, authenticating and joining the meeting, the loop breaks on `WM_QUIT`, otherwise translates and dispatches each message so SDK callbacks get delivered, and `CleanUPSDK()` runs once the loop has ended:

```cpp
MSG msg;
while (GetMessage(&msg, nullptr, 0, 0)) {
    if (msg.message == WM_QUIT) {
        break;
    }
    TranslateMessage(&msg);
    DispatchMessage(&msg);
}

// Cleanup
CleanUPSDK();
```